A real-estate assistant has a function that fetches a listing. The developer wants Claude to see the floor-plan picture along with the written description, and until now she has been typing summaries of each picture into plain text.

The tool runner, a beta helper in the Claude SDKs that runs tools when Claude calls them, allows richer results. Depending on the SDK's tool signature, a tool returns either a string or content blocks. A content block is a typed piece of content, and tool results can use text, image or document blocks, which is how a tool delivers multimodal results.

She checks which return forms her SDK's signature accepts. Where content blocks are accepted, her listing tool can return a text block for the description and an image block for the floor plan. A tool that returns a plain string produces a single text content block.